**Q: I just added my first `relevance` block to a Claude Code marketplace. Is there a way to check it before I publish?**

Run the validator from your shell and point it at the marketplace directory:

```bash
claude plugin validate ./my-marketplace
```

`claude plugin validate` reports errors and warnings on the `relevance` block, the part of a plugin's `marketplace.json` entry that tells Claude Code when to suggest the plugin. Each finding prints with the path of the field it concerns. The output ends with one of three verdicts: `Validation passed`, `Validation passed with warnings`, or `Validation failed`.

The validator also reports field limits. A recognized field whose value exceeds its limit invalidates the whole plugin entry, and users can't install that plugin from the marketplace until you fix it.